**Q: I'm new to Cowork and haven't hooked up any of my team's tools. I assume Anthropic's product-management plugin won't work until I do?**

That assumption is mistaken. The README of the product-management plugin, which is in Anthropic's knowledge-work-plugins repository, treats connected tools as a recommendation. It says, "Connect your project management and communication tools for the best experience. Without them, provide context manually."

With tools connected, the plugin can draw context from them. The README's stakeholder update example shows Claude pulling context from a project management tool, chat, and docs. With nothing connected, supplying that context is your job. The `/synthesize-research` example shows one way to do it, since there the user pastes 8 interview transcripts directly into the conversation.